Nadia leads developer enablement at a media company with several hundred engineers. She has approval to introduce AI coding agents and must submit a rollout plan, but she is unsure what should come first and when to open it up widely.

Anthropic's guide "Scaling agentic coding across your organization," reflecting insights as of August 2025, recommends an order:

1. Start small with a pilot group.
2. Build internal expertise.
3. Create the infrastructure for success.
4. Then scale deliberately, using hackathons and internal champions to drive adoption.

The reasoning behind the order is the guide's observation that the organizations seeing the most success with agentic coding were those building the strongest foundations, and not those moving fastest. In Nadia's plan, the company-wide push, with its hackathons and internal champions (employees who promote adoption among colleagues), belongs in the last phase, after the pilot, the expertise, and the infrastructure are in place.